API keys are one way of authenticating to Claude, and they are not mandatory in every case. A Developer API key is a secret created in the Claude Console that lets code call the Claude API, but Claude Platform also has authentication methods that use no key. The "Choose your path" guidance on the Authentication page of the Claude Platform documentation helps you select one of them.